An owner at an insurance brokerage on a Claude Enterprise plan has a spreadsheet plugin that only some analysts will want and a half-finished claims plugin that nobody should see yet. An older plugin is also due for retirement.

The organization's plugin marketplace, which owners on Team and Enterprise plans can create, handles all three. Setting the spreadsheet plugin to **Available to install** places it on the **Discover** tab, where members add it on their own if it is useful to them. Setting the claims plugin to **Not available** hides it from members, which is useful for staging a plugin before release. **Not available** also serves for deprecating plugins, so the older one can get the same preference. When the claims plugin is ready, the owner can give it one of the other preferences.